**Reading tokens, cost and model for one advisor consultation**

Suppose a report needs a line per consultation showing which advisor model answered, whether the thread has finished, how many tokens it used and what it cost. In the Claude Managed Agents beta, where an advisor is a more capable model consulted mid-turn, a single Python SDK call per thread supplies all of it. Below, `advisor_thread_ids` holds the ids from `session.thread_created` events and `client` is `anthropic.Anthropic()`:

```python
BETAS = ["managed-agents-2026-04-01"]
for thread_id in advisor_thread_ids:
    thread = client.beta.sessions.threads.retrieve(thread_id, session_id=session.id, betas=BETAS)
    usage = thread.usage
    print(thread.agent.type, thread.agent.model, thread.status,
          usage.input_tokens, usage.output_tokens, usage.list_cost.amount)
```

That call is `client.beta.sessions.threads.retrieve`.